Two agents are about to launch at an event-catering company. One reads guest lists from a CRM through an MCP server with a stored credential. The other only reformats menu text that arrives in the message. The developer wants an inexpensive way to learn whether each is wired correctly before real work begins.

Claude Managed Agents integrations handle this with a smoke test: one cheap probe turn sent into the session ahead of the kickoff, the message that starts the actual job. For the CRM agent it reads:

```
Confirm you can reach the CRM and list 1-2 items; don't start the task
```

The developer verifies the reply and then sends the real kickoff. The probe pays off whenever a job depends on MCP servers, credentials or locked-down hosts, because some failures there appear only on first use. The menu formatter has no external dependencies, so it skips the probe.